**Several setup messages, one possible missing step**

"Your admin needs to approve access", "Couldn't connect to Microsoft Graph", and "Connect your mailbox" can all show up on the setup screen of the Claude for Outlook add-in, and a further attempt may open a "Need admin approval" window that comes from Microsoft. An administrator who hears these reports from users should check for one skipped step that can produce any of them: granting Microsoft Graph admin consent for the tenant.